**Is `cmek_key_network_blocked` a sign that my API key or request body is wrong? It's a 400, so I keep rechecking my input.**

Your input isn't what the code points at. In the Claude Enterprise Plugins API, `cmek_key_network_blocked` and `cmek_key_disabled` both come with status 400, and both mean that your organization's customer-managed encryption key is unavailable.

That key encrypts a plugin version's files and five of its fields. While it is unavailable, archive downloads, plugin creates, version creates and served-version changes return one of these two codes. Reads and lists normally still succeed, with `display_name`, `description`, `manifest_version`, `release_notes` and `components` returned as `null`. Restoring the encryption key clears the errors.